**What is the rally-mcp plugin in the Claude marketplace, and who is it for?**

The rally-mcp plugin is Rally's MCP server, listed in the Claude marketplace. According to its listing, the server connects Rally to an agentic recruitment workflow, so an AI assistant can work with Rally on your behalf. The listing describes its intended users as research teams who want to accelerate synthesis, recruiting and study planning without leaving their AI environment. A team running studies in Rally is the audience it names, and the plugin's tools cover studies, recruiting, interviews and messaging.